**Static token or OAuth for a vault credential?**

*The service behind my agent's MCP server offers both. A long-lived token looks simpler to drop into Terraform, but which one is recommended?*

Choose OAuth when the service supports it. For an `anthropic_beta_vault_credential` in the Anthropic Terraform provider (in beta), an `mcp_oauth` credential with a refresh token is preferred over a long-lived static token. The recommendation applies only where the service offers OAuth, which yours does. Whichever kind you use, the credential's secret arguments are write-only, so Terraform sends them to the API without storing them in state or plans. The credential's `mcp_server_url` must also be the same URL as the agent's `mcp_servers` entry, because the API matches the two by URL alone.